`null` on an individual field of a per-product metric object in the Claude Enterprise Analytics API means that the value is not available. It is a different signal from a count of zero. A per-product metric object groups one product's metrics on a record, and `chat_metrics` is one of them. When user activity is filtered by project, its `distinct_skills_used_count` field is returned as `null`.